An IT developer at a publishing house is building an internal dashboard of workplace software. For Claude Enterprise, a colleague currently copies out by hand which integrations exist and which ones staff have asked for.

Those are connectors and connector requests, and the Admin API's Connectors API exposes both. It is in beta for Claude Enterprise organizations. Since December 9, 2026, a Compliance Access Key with the `read:compliance_org_data` scope can read them, so the dashboard can fetch both lists with such a key.

The dashboard may also need a history of decisions. For that, the developer reads the Compliance API Activity Feed, which records the approvals, denials, and blocks that Enterprise Admin API keys make. The Connectors API supplies the connectors and requests, and the feed supplies those recorded actions.